**Q: I assumed every message I send gets its own reply, but the TypeScript Agent SDK sometimes answers a few of them in one go. I match on `user_message_uuid` and some messages look unanswered. What am I missing?**

One turn can answer several merged messages, and a single ID cannot name all of them. For that case, Claude Agent SDK for TypeScript 0.3.259 added the plural field `user_message_uuids` beside `user_message_uuid`. It appears on a turn's first reply frame and on the turn's result, and it lists every user message that the turn answered. Go through that list and match the reply to each message in it. If you are on a release older than 0.3.259, upgrade to get the plural field.